Five parts of a Bundle are covered by one group of failures in the Claude Tag API, a beta restricted to Claude Enterprise organizations: its domain entries, credentials, plugins, repositories, and instructions. A request to change any of them can be refused with a code such as `bundle_attachment_not_supported` or `cmek_operation_unsupported`. The HTTP status is `400` for every code in the group, and the group is called Bundle errors.